**Design note: which Anthropic identity to expect in AWS logs for EFS**

Teams that monitor Enterprise Frontier Safeguards (EFS), in beta on Claude Platform, need to keep two Anthropic identities apart. One reaches the Amazon S3 bucket used as customer-owned storage. The other reaches the customer-managed key, an optional encryption key that the organization creates and registers with Anthropic. The AWS account numbers differ, so one comparison can't serve for both.

For the bucket, the event of interest is `AssumeRole` into the IAM roles that setup created. The reference value is whichever Anthropic AWS account the setup file named, and for the Claude Console's setup files that is `804820989669`. These calls are reviewed in AWS CloudTrail **Event history** in `us-east-2`, including for buckets hosted in other regions.

For the key, the reference is the identity named on the setup page for the key's service. Any call that doesn't come from your own team should come from it. When the log is AWS CloudTrail, expect `userIdentity.accountId` to be `915198916910` and `userIdentity.principalId` to finish with `:anthropic-cmek`. A check should test both fields.

Volume is a poor signal for the key. Anthropic's calls show up in the audit log only once the key takes effect, which can take up to a day after saving on a workspace that already serves traffic. Even then the log doesn't hold one call for each request, so the check should compare identities and not counts.

A caller outside these expectations, on the bucket or the key, goes to your Anthropic account team.